Getting search results from a chosen set of sites takes two entries when a Claude Managed Agents (beta) environment uses `limited` networking. The sites first go into the environment's `allowed_hosts`, which also opens them to code in the sandbox. For `web_search` to search those sites, they are listed a second time on the tool itself, in the setting named `allowed_domains`. Java and PHP write it `allowedDomains`, while C# and Go write it `AllowedDomains`.